**Comparison: Bare Values and Object Payloads in Zoom Video SDK for Web Change Events**

Several events in the Zoom Video SDK for Web announce that a status, state or capability has changed, but they differ in what the handler receives. The events reference in the Zoom plugin for Claude shows two patterns: a bare value, meaning the typed value is the handler's argument, and an object payload, meaning the value sits in a named field.

| Event | Fires when | Handler receives |
|---|---|---|
| `command-channel-status` | the command channel status changes | a bare `ConnectionState` |
| `live-stream-status` | the live stream status changes | a bare `LiveStreamStatus` |
| `subsession-state-change` | the subsession state changes | an object with `status`, typed `SubsessionStatus` |
| `far-end-camera-capability-change` | camera capabilities change | an object with `userId` (number) and `ptz`, typed `PTZCameraCapability` |

The first two rows need no field lookup, because the argument is already the `ConnectionState` or `LiveStreamStatus`.

```typescript
client.on('command-channel-status', (payload: ConnectionState) => {});
client.on('live-stream-status', (status: LiveStreamStatus) => {});
```

The other two wrap their data. For a subsession, the wrapper has a single field. For the camera, it also includes a numeric user ID beside the capability value.

```typescript
client.on('subsession-state-change', (payload: {
  status: SubsessionStatus;
}) => {});

client.on('far-end-camera-capability-change', (payload: {
  userId: number;
  ptz: PTZCameraCapability;
}) => {});
```

Another subsession event follows the single-field pattern as well. On receipt of a broadcast message, `subsession-broadcast-message` fires with an object whose one field is the string `message`.